An ML engineer has confirmed that telling his agent team "time matters" is wired up correctly. Next he wants to check the version where the agents see a deadline instead, and he expects to rewrite the test.

It takes one swapped line in the Claude Cookbook notebook "Multi-agent teams under latency pressure and budgets" (Python, Messages API, September 18, 2026). The smoke test runs the pressure arm, which shows a running clock and adds a time-matters sentence to each prompt:

```python
result = await run_team(QUESTION, latency_pressure=True)
```

For the budget arm, which puts a time allowance on the clock line and adds no prompt text, he swaps in:

```python
result = await run_team(QUESTION, latency_budget_seconds=60)
```

Passing both arguments raises a `ValueError`, since the arms are separate. The notebook defaults to `claude-fable-5-1`, and the effect may vary on Claude Opus 5 and earlier models, where the approach has not been fully tested.